**Worked example: matching requests to skills in X Content Intelligence**

Consider a user who wants to post on X (Twitter) about gardening and who has added X Content Intelligence to Claude. This plugin, found in the Claude marketplace and powered by Apify, is described as scraping X for insights, analyzing community trends and tone, and generating matching posts, replies and content calendars. The user makes three requests, and each can be checked against the descriptions of the plugin's skills.

*First request: "what's trending on X".* This wording appears among the sample requests for the skill named x-insights, which scrapes X content and analyzes it for insights. The request belongs there.

*Second request: "draft a thread".* Here the user wants something written. The phrase is one of those listed for x-content-generator, the skill that generates X content based on community insights and trends.

*Third request: "write a tweet".* The user again wants new text, and this phrase is also on the list for x-content-generator. Had the user said "create X content" or "generate posts for X" instead, the match would have been the same, since that skill's description names both phrases.

Taken in order, the three requests follow the sequence in the plugin's own summary, which starts with scraping and analysis and ends with generating content that matches the community's trends and tone.